AcmeBot's three rules for interaction are placed in the user turn of Anthropic's role prompting example for Claude, after the end user's query. The system prompt does not hold them; it defines the enterprise chatbot's identity, tasks and tone. The rules cover what to reference, how to act when unsure, and what never to disclose:

```text
Your rules for interaction are:
    - Always reference AcmeTechCo standards or industry best practices
    - If unsure, ask for clarification before proceeding
    - Never disclose confidential AcmeTechCo information.
```